**Four mistaken beliefs about the Claude Files API**

Developers use the Files API to store a file and cite its `file_id` in Messages API requests. The corrections below assume Python code calling `client.files` in `anthropic` SDK 0.124.0 or later.

**"Listing and cleaning up files adds to the bill."** It doesn't. Upload, list and delete are free operations. The cost appears when a file's content is used in messages, where it is billed as input tokens.

**"An expiry can be extended if the file turns out to be useful."** The expiry is decided once, through `expires_in_seconds` on the upload call. It is counted from the upload and can't be changed afterward. This upload lasts one day:

```python
temporary = client.files.upload(
    file=Path("report.pdf"),
    expires_in_seconds=86400,
)
print(f"Expires at: {temporary.expires_at}")
```

**"The old beta header is harmless to keep."** The Files API is out of beta, and the header `files-api-2025-04-14` changes the response. A request that sends it gets `expires_at` back only when an expiry was set. Through `client.files` with no beta header, a file without an expiry has `expires_at` equal to `None`.

**"Expired means guaranteed to be deleted."** Expiry has one effect that applications feel directly: a message that references an expired file fails. It is not a guaranteed-deletion control, however. Anyone who plans to depend on it for data handling should first read "File expiration" in the Claude Platform Files documentation.